**Deleted files in the Claude Compliance API feed have an ID but no name**

*Q: File deletion events: `filename` empty. How do I get the name?*

Once the file is deleted, its name can't be looked up. In the Claude Compliance API activity feed (`GET /v1/compliance/activities`), the `claude_file_deleted` activity records that a file was deleted, and its `filename` field is deprecated and no longer populated.

What the event reliably gives you is `claude_file_id`, a required field holding the tagged ID of the deleted file, e.g. "claude_file_01HX...". Use that ID to identify the file in your records. The activity also has an `actor` and optional fields such as `created_at` and `organization_id`.